**`client.beta().files()` in Java and Rust**

`client.beta().files()` opens the beta Files API namespace in the Anthropic Java and Rust SDKs, while `client.files()` opens the stable one. The method for adding a beta follows each language's casing:

| SDK | Add a beta with | Beta namespace free of `files-api-2025-04-14` from |
| --- | --- | --- |
| Java | `.addBeta()` | 2.59.0 |
| Rust | `.add_beta()` | 0.1.0, the first release |

Java releases before 2.59.0 still send that header from the beta namespace.